Colorists at a film post-production studio have relied for weeks on a plugin version that failed its content scan and was let through by an organization owner in claude.ai. The studio's developer wants to know what happens if that exception ends.

In the Plugins API, which is limited to Claude Enterprise organizations, an allowed failure can appear in `content_scan` as `completed` with `warn`. While it reads that way, the ordinary `warn` rules apply: members can be served the version, and the developer can make it the served version.

Once the version stops being allowed, the API reports the verdict of its newest completed scan. If the served version then reads `fail` or `unknown`, the plugin is withheld from members, and an earlier version is not served instead. Before the exception ends, the developer can serve a version whose scan passed:

```
POST /v1/organizations/plugins/{plugin_id}
{"served_version_id": "<the new version's ID>"}
```